**Q: We run customer support in Gleap. Is there any way to handle tickets from inside Claude?**

Yes. The Claude marketplace lists a plugin called Gleap, at claude.com/marketplace/plugins/gleap, for working a Gleap support queue from Claude. According to its listing, it covers two jobs. One is triage of the inbox, which means sorting out what needs attention. The other is drafting grounded replies to tickets, which its draft-support-reply skill bases on the help center and the customer's history. The listing attaches a condition to those replies: they are "sent only after you approve them." Claude writes the draft, and the approval stays with you.